Customers of a no-code chatbot builder pick their own model from a dropdown that runs from `claude-haiku-4-5` to `claude-fable-5-2`. The developer wants one fixed senior model to give planning guidance behind all of them, without a lookup table.

The Claude API advisor tool (beta) pairs an executor, the request's `model`, with an advisor set in the tool definition. Only two models are accepted as advisor by every supported executor: `claude-mythos-5-2` and `claude-fable-5-2`.

```json
{
  "type": "advisor_20260301",
  "name": "advisor",
  "model": "claude-fable-5-2"
}
```

The limit comes from the top of the dropdown. When the executor is `claude-fable-5-2` or `claude-mythos-5-2`, those same two models are the only advisors allowed. Any other choice returns a 400, even `claude-fable-5-1` or `claude-mythos-5-1`. Both universal advisors return encrypted advice (`advisor_redacted_result`), which the builder can replay but cannot display.